**I forward the `anthropic-beta` header untouched from Claude Desktop to Bedrock using InvokeModel. That should be enough for the Auto mode review, right?**

It isn't. With the InvokeModel format, Amazon Bedrock looks for beta values in the `anthropic_beta` field of the request body and doesn't read them from the `anthropic-beta` header. Claude Desktop sessions that ask the model provider to review Auto mode actions carry one of two values in that header: `dangerous-tool-use-2026-09-03`, or `dangerous-tool-use-2026-10-15` in newer versions of Claude Code. For every request whose header holds either value, your LLM gateway needs to put that same value in the `anthropic_beta` field. Handle both, because a request carries one or the other.